**Getting the redirect URI right for the remote Microsoft 365 connector**

Claude Desktop on 3P signs in to the remote Microsoft 365 connector through an app registration in the organization's own Microsoft Entra tenant, and that registration's redirect URI has to meet two conditions. Its value must match `http://127.0.0.1/callback` exactly, and it must sit under *Mobile and desktop applications*, not *Web*. An administrator who types a different address, or enters the right one under *Web*, needs to go back to the registration and fix it. During setup, either mistake surfaces as the redirect mismatch error `AADSTS50011`.